A wedding-planning platform first created its vendor-quote comparison agent from a Python script. The team now wants the definition kept as a file and applied with `ant apply`, and a developer wonders where the setting for parallel batch work should live.

In Claude Managed Agents (beta), that setting is the `multiagent` block. It enables dynamic workflows, in which the agent writes a workflow and starts a run across many agents. The script passed it to `client.beta.agents.create()`:

```python
multiagent={"type": "multiagent_20261001", "workflows": {"type": "enabled"}},
```

An `ant apply` agent file carries the same block in its YAML frontmatter (other fields left out here):

```yaml
---
multiagent:
  type: multiagent_20261001
  workflows:
    type: enabled
---
```

The type and keys are unchanged. Workflows default to enabled on this type, but the setting should still be written out, and the system prompt still needs a line on when to start a run.